To check whether a trainee already has Claude access, a course-booking app at a telecom company downloads the entire member list, lowercases every address and strips anything after a plus sign. The developer suspects this is wasted effort.

It is. The Admin API's `GET /v1/organizations/users` accepts an `email` filter that looks up a specific member of a Claude Enterprise (claude.ai) organization. The match ignores letter case, so `Jane@Example.com` is fine as typed. It also tolerates common variants of one address: `jane+hiring@example.com` matches `jane@example.com`. With the Python SDK:

```python
import anthropic

client = anthropic.Anthropic()

users = client.organization.users.list(email="jane@example.com")

for user in users:
    print(f"{user.id}: {user.email} ({user.role})")
```

The call needs an Enterprise Admin API key with the `read:members` scope, set in `ANTHROPIC_API_KEY`.